**Q: I'm new to Zoom apps. What kinds of visual experiences can the Layers API produce?**

The Zoom Apps SDK Layers API has four modes, according to the Layers API reference in the partner-built Zoom plugin for Claude. Team mode pairs the `immersive` view with the `person` cutout to show background-removed participants on a canvas, which suits a podcast, talk show or classroom. Presentation mode uses `immersive` with the `rectangle` cutout and shows full-width participant video tiles, for presentations and branded meetings. Camera mode is an overlay on the user's own camera feed, drawn with off-screen rendering (OSR), for branding, name tags and effects. Controller mode is a sidebar app that coordinates the Layers modes, and it is required for Team, Presentation and Camera alike.